A pilot program has ended, and the tenant administrator wants Claude to stop reaching staff mail and files. She blanks one ID field, saves, and later hears that a team with its own settings still has access, as does a colleague who never closed the app.

Turning off the Microsoft 365 connector for Claude Desktop takes more than that. On the Claude for Government Config page, under **Integrations**, she opens the **Microsoft 365** card, clears both **Tenant ID** and **Client ID**, and saves. She repeats this at each level where the card is set, which includes the group scope used for that team. Even then the change is not instant for everyone: members who already have Claude Desktop open keep the connector until the app relaunches, which accounts for the colleague who left it running.